**Q: I'm building a settings screen with a dropdown for thinking mode: off, adaptive, extended. Which of these apply when the user picks Claude Fable 5.2?**

Only adaptive. On Claude Fable 5.2 (`claude-fable-5-2`), adaptive thinking is always on, it can't be turned off, and it's the model's only thinking mode. Adaptive thinking means that the model decides how much to think, steered by the effort parameter. "Off" therefore has nothing to map to. "Extended" refers to extended thinking, the manual `budget_tokens` mode on earlier models, which Claude Fable 5.2 doesn't offer. A more useful control for that screen is an effort selector, because effort is how thinking depth gets adjusted on this model.